**Is there a way for Claude to work on the PowerPoint deck I already have open, instead of making a separate file?**

One option is auxi, a plugin listed in the Claude marketplace. It lets Claude work directly in your open PowerPoint presentation, and it does this through the auxi add-in for PowerPoint. The listing sums up its jobs this way: "Check brand compliance, insert bios, tombstones and library slides, and generate new slides in PowerPoint with auxi." In practice that covers three kinds of work: comparing a deck with brand guidelines, pulling in existing content such as team bios and deal tombstones, and drafting new slides. You need an active auxi license, and the add-in must be installed, running and signed in.